The value `claude_in_chrome` in `product_surface` labels just one of three kinds of Claude in Chrome conversation in the Compliance API: local sessions on the user's machine. Side panel conversations that ran as a Cowork session in the cloud come from the remote session endpoints as `cowork_remote`, and those that ran as a chat in the unified Claude experience come from the chat endpoints. Neither has a field tying it to the browser extension, so a Claude Enterprise export must add all `cowork_remote` sessions and all chats.